To let a federated workload read a flagged message from any workspace in a Claude Platform organization, an organization admin has to act personally in the Claude Console and create the Workload Identity Federation rule there, targeting a service account with the `admin` organization role. Nobody but an organization admin can later edit that rule or change the signing keys of its issuer. The scope that opens this Safety Cases API endpoint is `flagged_messages:read`.